**Q: We hold a long-lived MCP event stream open all day. If the server has to skip some events halfway through, does the stream drop, or do we get told somehow?**

You are told, and the stream stays up. Push mode in the MCP Events extension (SEP-3415, created 2026-10-05) is the long-lived `events/stream` request that delivers events as notifications. The server reports a gap (skipped events) with this notification:

```
notifications/events/active {cursor:<fresh>, truncated:true, _meta.subscriptionId}
```

It is sent initially, and it is sent again mid-stream if a gap occurs later, so your handler should not treat `notifications/events/active` as a one-time message at startup. Delivery continues on the same stream afterward. The `cursor` value is the fresh opaque position that the server reset to, and the client SHOULD persist it.